A procurement coordinator at a construction firm has a vendor waiting on a signature. The vendor's confidentiality agreement came back from screening with the top rating, and he asks whether a lawyer still has to look at it.

In the `triage-nda` skill of Anthropic's legal plugin, that top rating is GREEN, meaning standard approval. The skill gives it only to an NDA (non-disclosure agreement) that meets all of its GREEN conditions. Its routing reads: "Approve via standard delegation of authority. No counsel review required." The action is to proceed to signature under that standard delegation, and the skill lists the typical timeline as the same day.

One caution applies to everything the skill produces. It states that Claude assists with legal workflows but does not provide legal advice, and that all analysis should be reviewed by qualified legal professionals before being relied upon.